# Worked example: reading one day of a Get Cost Report response

The Claude API's Get Cost Report endpoint (`GET /v1/organizations/cost_report`, part of the legacy Usage and Cost API) reports an organization's costs in daily time buckets. Here is one bucket from the response's `data` array:

```json
{
  "ending_at": "2025-08-02T00:00:00Z",
  "results": [
    {
      "amount": "123.78912",
      "context_window": "0-200k",
      "cost_type": "tokens",
      "currency": "USD",
      "description": "Claude Opus 5.5 Usage - Input Tokens",
      "inference_geo": "global",
      "model": "claude-opus-5-5",
      "service_tier": "standard",
      "speed": "standard",
      "token_type": "cache_creation.ephemeral_1h_input_tokens",
      "workspace_id": "wrkspc_01AbCdEfGhJkLmNpQrStUvWx"
    }
  ],
  "starting_at": "2025-08-01T00:00:00Z"
}
```

**Which period is covered?** A bucket has three fields: `starting_at`, `ending_at` and `results`. The start is inclusive and the end is exclusive, so this bucket spans 1 August 2025 from midnight to midnight UTC, and the instant `2025-08-02T00:00:00Z` falls outside it.

**What does an item contain?** Each entry in `results` is a cost item with eleven fields: `amount`, `context_window`, `cost_type`, `currency`, `description`, `inference_geo`, `model`, `service_tier`, `speed`, `token_type` and `workspace_id`.

**How much was spent?** `amount` is a decimal string in the currency's lowest unit, which for USD is cents, and it can hold fractions of a cent. The value `"123.78912"` is therefore 123.78912 cents, or roughly $1.24. It is not $123.79.

**What was the money for?** The `cost_type` of `"tokens"` marks a token cost, as opposed to `"code_execution"`, `"session_usage"` or `"web_search"`. The model was `claude-opus-5-5`, described as "Claude Opus 5.5 Usage - Input Tokens". The usage fell in the `"0-200k"` input context window, on the `"standard"` service tier at `"standard"` speed, with an inference geo of `"global"`. Its `token_type` was `"cache_creation.ephemeral_1h_input_tokens"`.